**Q: A teammate set up a credential on our Claude Tag Bundle and then lost the token. I figured I could just list the Bundle's credentials and copy the secret out of the response. Will that work?**

No. List Bundle Credentials, the beta Claude API endpoint at `GET /v1/organizations/claude_tag/bundles/{bundle_id}/credentials`, does not return any secret, so the lost token won't be in the response. What you do get is the list of credentials that the Bundle holds, sorted by `created_at` with the newest at the top. That order helps you spot the entry if your teammate created it recently, since it will be near the start of the first page.